**How can I watch or stop sub-agents in the Claude Code VS Code extension?**

*When Claude spins up several sub-agents I lose track of who is doing what. I'd love an overview, and a way to halt one that's gone off course.*

Look at the footer for an "N agents" pill. Claude Code 2.1.269 (September 11, 2026) added an agent map to the VS Code extension, and that pill opens it. The map shows the session's sub-agents with a card for each one, a Stop agent control, and transcripts. Those transcripts are read-only.

The same release gave Focus view in the extension live progress rows for running subagents, placed under the tool-call groups, so you can also follow their progress there.